An automated dependency update proposes bumping `Anthropic` from a 3.X release to version 10 in a public library's self-checkout kiosk software. The volunteer maintainer wonders why the number jumps so far, and he has no time this month to rework his Claude calls.

The package name changed hands. Versions 3.X and below of the NuGet package `Anthropic` were the community-built tryAGI SDK. From version 10 onward, the same name carries the official Anthropic SDK for C#. The community client now lives in a separate package called `tryAGI.Anthropic`.

Accepting the update would therefore move the kiosk to a different client library. To continue using the former client, the maintainer needs to update the project's package reference from `Anthropic` to `tryAGI.Anthropic`. When he is ready for the official SDK, he installs `Anthropic` at version 10 or later.